Besides its main outcome, a rheumatologist's trial will track a few other things, such as daily function and how patients feel. He assumes a sentence on each is enough. The clinical-trial-protocol skill in Anthropic's anthropics/healthcare repository asks for more. These additional outcomes are secondary endpoints, and Claude describes each of them, 2-5 in all, in Section 8.1. Every entry takes the endpoint name from Section 3 of the protocol and gives the measurement procedure in detail similar to the primary endpoint. It specifies the validated instrument by name, version and scoring. It sets timing per the Schedule of Activities, identifies the assessor who performs the measurement and describes quality control. The rheumatologist should expect a full entry for each secondary endpoint.